**Q: Our plant already reads the morning report from the daily-production-report skill. My understanding is that the Today panel in morning-plant-pulse keeps that same order. Is that so?**

Yes. In Anthropic's Claude for Manufacturing plugin, the Today panel of the Operations Command Center dashboard follows the morning report's order from `daily-production-report/SKILL.md`, and the dashboard is where that report now lives. The sequence is:

1. Safety lines and safety-flagged diagnosis records
2. "Blocked — safety status unknown" records
3. Freshness banner
4. Today's actions
5. Output against plan
6. OEE (overall equipment effectiveness)
7. Downtime
8. Priced losses
9. Exceptions
10. Data problems
11. "Checked, nothing wrong"

The safety-flagged records and the blocked records appear only when there are any.